Aisha sells vintage clothing and asked for a look at customer chargebacks across a long stretch of months. Her report came back with one payment account marked as left out. The review-reputation skill in Anthropic's Small Business plugin fetches PayPal disputes opened in the chosen window, and it notes that PayPal throttles aggressively on wide date windows. On the first rate-limit error, the skill tells Claude to stop fetching from PayPal, record this line in the report's Sources list, and continue with everything else:

```
PayPal: rate-limited — not included
```

Claude is told not to retry silently. It suggests a narrower window instead. Aisha's next step is to rerun the review over a shorter date range, and the Sources line tells her that her PayPal disputes were not counted this time.